Anthropic's Linked billing emails keep a customer informed about an app that bills usage to its Claude organization. The recipients are the organization's Admin and Billing members. Among the events that send one are these three: the connection is made, the customer unlinks the app, and spend reaches 80 percent of the app's spend cap, which is the monthly US dollar limit on what the app can bill that customer. Linked billing is a beta feature of the Claude API.